**Moving the bootstrap example from sample data to real data**

Adapting Anthropic's Python bootstrap reference server for Claude in Office to a real organization involves two changes to its access rules. The sample users and groups are only placeholders, so actual Entra Object IDs (GUIDs) need to take their place. The README also recommends that the rules come from the organization's real source of truth, such as a DB or config service, rather than staying in memory. Both pieces of advice concern `RULES` in `config.py`.